An organization-managed device can still let users download remote files of any size through Claude Desktop. This occurs when the app sees no administrator sign (no managed profile, policy, or bootstrap server configuration, for example), as on a device configured locally by its user or one that received the local configuration file from a script. There, Claude Desktop 6.6395.0 and later treat an unset `remoteFileDownloads` as `all`, while earlier versions treat it as `limited`. Setting `remoteFileDownloads` to `limited` explicitly restricts the downloads.